# Zoom RTMS Message Types: Handshakes, Events and Media

The Zoom plugin for Claude is a partner-built plugin in Anthropic's knowledge-work-plugins repository on GitHub. Its RTMS skill includes a data-types file, `references/data-types.md`, which describes itself as a complete reference for all RTMS enums and constants. An enum is a fixed list of named numeric values. The file covers RTMS_MESSAGE_TYPE, RTMS_EVENT_TYPE, RTMS_ZCC_VOICE_EVENT_TYPE and RTMS_STATUS_CODE, among others.

RTMS_MESSAGE_TYPE assigns each message between an RTMS client and the RTMS server a number, a name and a direction. Value 0, UNDEFINED, is the default and has no direction.

Two handshakes occupy values 1 to 4. For signaling, the client sends SIGNALING_HAND_SHAKE_REQ (1) and the server replies with SIGNALING_HAND_SHAKE_RESP (2). For media, the client sends DATA_HAND_SHAKE_REQ (3) and the server replies with DATA_HAND_SHAKE_RESP (4). The media handshake's names use the word DATA rather than MEDIA.

Events and readiness come next in the numbering. EVENT_SUBSCRIPTION (5) goes from client to server and both subscribes to and unsubscribes from events. EVENT_UPDATE (6) is the server's event notification. With CLIENT_READY_ACK (7), the client tells the server that it is ready to receive media.

Media itself always travels from server to client, with one message type for each kind:

- 14 MEDIA_DATA_AUDIO: audio data
- 15 MEDIA_DATA_VIDEO: video data
- 16 MEDIA_DATA_SHARE: screen share data
- 17 MEDIA_DATA_TRANSCRIPT: transcript data
- 18 MEDIA_DATA_CHAT: chat data